`SKILL.md` is the file that every Agent Skill must contain. An Agent Skill is a package of instructions, metadata and optional resources that Claude uses when relevant. The file opens with YAML frontmatter between `---` lines, holding two required fields, `name` and `description`. A Markdown body comes next, typically a title, an Instructions section and an Examples section.

```markdown
---
name: your-skill-name
description: Brief description of what this Skill does and when to use it
---

# Your Skill Name

## Instructions
[Clear, step-by-step guidance for Claude to follow]

## Examples
[Concrete examples of using this Skill]
```